**We use Google Workspace to sign in to Claude apps gateway. I assumed group membership arrives in the login token, so can I just write policies per group?**

Not without extra setup. Google's id_tokens don't include a `groups` claim, so Claude apps gateway has no group information from the token alone. To use group-based policies in `managed.policies` with Google Workspace as the identity provider, configure `oidc.google_groups` in `gateway.yaml`. That setting looks up the groups each user belongs to through the Admin SDK Directory API, and it does so using a service account that has domain-wide delegation.

If you skip `oidc.google_groups`, write your policies to match on `email_domain` instead of on groups.